**I've built a few MCP servers, but this one is failing most of its mcp-builder evaluation questions. Where does the guide suggest looking?**

For low accuracy, meaning many failed evaluations, the evaluation guide of the mcp-builder skill in Anthropic's anthropics/skills repository gives five checks. Review the agent's feedback for each task, which appears in the report from `scripts/evaluation.py`. Check whether the tool descriptions are clear and comprehensive, and verify that input parameters are well documented. Consider whether the tools return too much data or too little. Finally, make sure the server's error messages are actionable. Apart from the first, these checks all concern the MCP server's tools and their output.